# Questions and answers: Claude Code messages you resolve somewhere else

Several Claude Code messages send you to another service, app or network setting, or ask you to start over differently.

**Claude Code couldn't revoke my MCP sign-ins. What now?**
For `Couldn't revoke <N> MCP sign-ins` and the singular `Couldn't revoke the MCP sign-in for`, the revoking is left to you. MCP stands for Model Context Protocol. The message names the service, and you revoke each sign-in at that service.

**And if the message concerns GitLab?**
`Couldn't finish removing your saved GitLab` has a similar remedy. Every token has to be revoked by you at whichever service issued it.

**Did my push notification change go through?**
If `may not be saved to your account` appeared after you changed a push notification setting, the Claude mobile app is the place to verify. Check the setting there to see whether it was saved.

**Why does Remote Control say the answer wasn't the server's?**
The full text is `The answer was not the server's. A proxy may have answered in its place.` Make sure `api.anthropic.com` gets through your proxy or network, and rerun `claude remote-control` afterward.

**My session never started after I picked a folder on claude.ai. What should I try?**
This shows up in two forms: `Didn't start session <id>` with `(its folder was picked on claude.ai)` after it, or a session title beginning `Couldn't start —` that mentions a picked folder. Apply the fix if the message or title gives one. When neither does, create a new session and don't pick a subfolder.